**How do I fetch just one version of a plugin through the API instead of going through everything?**

Use the Get Plugin Version endpoint of the Claude Plugins API. It is a `GET` request that takes the Plugin's ID and a version in the path:

```
GET /v1/organizations/plugins/{plugin_id}/versions/{version}
```

The endpoint does one of two things depending on what you put in `{version}`. Give it a Plugin Version ID and it retrieves that specific version. Give it `latest` and it retrieves the Plugin's newest version. The Plugins API is available to Claude Enterprise organizations only, so Claude Platform (Claude Console) organizations and organizations with HIPAA readiness enabled cannot call it.